At a radio station, Claude arranges the overnight playlist by operating scheduling software on a 1024x768 virtual screen. The developer wants the newer computer use tool on the Claude API to behave just as the current one does. Today's `tools` entry, sent with the `anthropic-beta: computer-use-2025-11-24` header, is:

```json
{
  "type": "computer_20251124",
  "name": "computer",
  "display_width_px": 1024,
  "display_height_px": 768,
  "display_number": 1
}
```

Its equivalent, sent with no beta header, is shorter:

```json
{
  "type": "computer_toolset_20260801",
  "configs": {
    "zoom": { "enabled": false }
  }
}
```

Five old fields cannot be carried over, since the toolset rejects each one: `name`, `display_width_px`, `display_height_px`, `display_number` and `enable_zoom`. The `configs` object is there because the old entry never set `enable_zoom` and therefore had zoom off. Leaving `configs` out would accept the toolset's default and let Claude zoom.